**I assumed the Zoom plugin's debug-zoom-integration skill only points Claude at the REST API and OAuth references. Correct?**

That covers only two of seven. While debugging, the debug-zoom-integration skill routes to these Zoom reference areas, listed under its Reference Routing heading:

- `oauth`
- `rest-api`
- `webhooks`
- `meeting-sdk`
- `video-sdk`
- `rtms`
- `zoom-mcp`

So beyond `oauth` and `rest-api`, the routing list has an entry for webhooks, two separate SDK entries (`meeting-sdk` and `video-sdk`), `rtms` and `zoom-mcp`. The skill is part of the partner-built Zoom plugin in anthropics/knowledge-work-plugins, whose README says the plugin routes into the right Zoom references without making the user read the whole doc tree first.